**Auto-resume is on, yet my output still ends abruptly**

*I set `BetaAutoResumeMiddleware(max_resumes=3)` in the Python SDK and one document came back incomplete anyway. How?*

Automatic resuming for Resumable Messages (beta) doesn't guarantee a finished turn. There are two ways to end up with an unfinished response. The turn can reach your limit on resuming requests, three in your setup, before the output is done. Or a response can stop without a resumption token, leaving the SDK nothing to continue from; short responses in particular might not get one.

Your application should therefore check the last response before using it. Look at `stop_details` and `stop_reason`, where `end_turn` means the turn is finished.